Configuring an AWS KMS key for use with Claude Platform or Claude Enterprise doesn't have to begin with manual steps, because Claude Code can set up the feature. This feature is called CMEK, short for customer-managed encryption keys. To hand the job over, type a request in Claude Code that starts with `/claude-api` and names the key service:

```text
/claude-api help me configure a customer-managed encryption key with AWS KMS
```